A host that already runs its workload in a VM, a container or another sandbox can send that workload's traffic through the HTTP proxy of Anthropic's Sandbox Runtime (srt) without having srt start a sandboxed child. The host starts the proxy alone and directs the workload's traffic to it. The command for this standalone mode is `srt-proxy`, which can also be written `srt proxy`, and it comes from the anthropics/sandbox-runtime repository on GitHub.